For a cycling club, a volunteer built an agent on Claude Sonnet 4 that edits a file of race results, runs a script to total the points, and clicks through the club's website to post them. He borrows a friend's upgrade notes, written for a move from Claude Sonnet 4.5 to Claude Sonnet 5.6.

Those notes lack two steps that belong to Claude Sonnet 4 alone. One is updating the text editor tool and the code execution tool, which do his file edits and script runs. The other is handling the context window stop reason, in the code that checks why a response ended. The Claude Sonnet 4 steps also cover earlier Sonnet models such as Claude Sonnet 3.7.

The website clicking is different. Moving from an earlier version of the computer use tool to the computer use toolset applies to every starting model.